# Troubleshooting plugins and worktrees in a Claude Code monorepo

**A teammate lacks a plugin that is listed in `enabledPlugins`.**
The `enabledPlugins` project setting turns a plugin, such as a code intelligence plugin that connects Claude to a language server, on for everyone in the repository. Installation is still up to each person, so the teammate needs to install it.

**Installing from the official marketplace is not possible on a restricted network.**
That marketplace lives on GitHub, and installing from it needs network access to GitHub. Add the marketplace from an internal Git host or a local path.

**The root `.claude/settings.json` or `.claude/rules/` is missing from a sparse worktree.**
A sparse worktree is a git worktree limited by the `worktree.sparsePaths` setting. Root-level files such as `package.json`, `tsconfig.base.json`, and lock files always arrive, but root-level directories do not. Add `.claude` to `sparsePaths`. Entries must be directories, not individual files.

**Permission rules or hooks from a package's settings do not apply in the worktree.**
Claude Code reads `sparsePaths` and `symlinkDirectories` from the starting directory before the worktree exists. Once it is created, the working directory is the worktree root, not the subdirectory you launched from, so project settings come from the checked-out copy of the repository root's `.claude/settings.json`. Move those rules and hooks into the root file.

**`extensions.worktreeConfig` shows up in the shared `.git/config`.**
Git needs this entry enabled while a sparse worktree exists. Claude Code removes it after the last worktree is removed, provided that Claude Code was the one to add it. An entry that Claude Code did not add is left in place.